Rashid runs the tooling for a catering company and tries to save a new agent note about suppliers. The save is refused because another note is in the way, and he has to decide what to do about the one blocking him.

In the beta Memories API for Claude Managed Agents, this refusal is the `memory_path_conflict_error` (HTTP status 409), and its `conflicting_memory_id` field references the memory in the way. The fix depends on Rashid's aim. To free the path, he renames or deletes that memory and then retries. To change that memory instead of creating a new one, he updates it.

```
POST   /v1/memory_stores/{memory_store_id}/memories/{memory_id}
DELETE /v1/memory_stores/{memory_store_id}/memories/{memory_id}
```

He puts the conflicting ID in `{memory_id}`. The blocker turns out to be an older supplier note, so he updates it with `POST`.